# Mapping remote session transcripts to database tables

A Claude Enterprise organization that loads remote (cloud) session transcripts into SQL can model the Compliance API's `/v1/compliance/apps/sessions/remote/{session_id}/messages` response with two tables. The response has a `session` envelope and a paginated `data` array of messages.

```sql
CREATE TABLE sessions (
  id TEXT PRIMARY KEY,
  user_email TEXT,          -- from the list endpoint
  started_by_user TEXT,     -- from the list endpoint
  claude_project_id TEXT,   -- from the list endpoint
  scheduled_task_id TEXT    -- from either endpoint
);

CREATE TABLE messages (
  id TEXT PRIMARY KEY,
  session_id TEXT,
  position INTEGER,         -- order as returned
  role TEXT,
  created_at TEXT,
  content TEXT,             -- JSON array of blocks
  sent_by_user_id TEXT,
  content_unavailable BOOLEAN
);
```

Three session columns are filled from the remote session list, because the transcript envelope always reports `user.email_address`, `started_by_user` and `claude_project_id` as `null`. Upserting from the envelope would overwrite good values. `scheduled_task_id` has no such problem, since both endpoints give the same value.

The `position` column is the loader's own counter. Messages arrive oldest first unless `order=desc` is passed, and queries should sort on `position`. Sorting on `created_at` can scramble turns, because it is a commit timestamp that consecutive messages can share or slightly invert.

`role` takes the value `user` or `assistant`. `content` stores the array of `text`, `tool_use` and `tool_result` blocks, such as `{"type": "text", "text": "...", "truncated": false}`.

`sent_by_user_id` must be nullable. It identifies who sent a user message on an agent-owned session when that sender is attributable, and it is `null` everywhere else, including on all assistant messages. A row with `content_unavailable` set to `true` stands for a message whose content the API could not return at all, for example because it exceeded size bounds.